**Q: Alarms and timers through Claude on Android: does Claude run them, or does my phone?**

Your phone does. When you ask Claude on Android for an alarm or timer, Claude automatically creates the alarm or starts the timer, and your device's Clock app handles it from there. You receive notifications as normal when the alarm goes off or the timer ends.

Plain requests are enough:

- "Set an alarm for 7 AM tomorrow."
- "Start a 20-minute timer for my workout."

Timers suit cooking, workouts or any other activity. Alarms and timers are supported on all Claude plans.